Before letting her team try Claude on a real deal, a managing director asks what the deliverable looks like. She wonders whether to expect a single tab of numbers or something her investment committee (IC) would recognize.

Claude Academy's "Build financial models" use case offers a worked answer. In that example, Claude produced a multi-sheet Excel model formatted to match the firm's IC template. It had five sheets:

- **Executive Summary:** deal parameters, three-scenario returns, investment thesis and risk overview.
- **Financial Model:** 5-year projections.
- **Scenario Analysis:** three scenarios plus a sensitivity table for IRR (internal rate of return) across 25 combinations.
- **Risk Assessment:** seven risks, each with likelihood, impact and mitigation approach.
- **Comps & Valuation:** public healthcare SaaS companies compared with the target.

The example prompt asked Claude to retrieve the template from Box and use it as the structure.